**Q: If a claude.ai artifact has to be one HTML file, how can web-artifacts-builder work with a multi-file React project?**

Bundling resolves it. Anthropic's web-artifacts-builder skill exposes scripts for two jobs. The first helps Claude efficiently set up a basic React repo. The second runs after editing is done and uses Parcel to bundle everything into a single file, which meets the single-HTML-file requirement for artifacts, the interactive content that Claude displays alongside the chat. In its November 12, 2025 article "Improving frontend design through Skills," Anthropic calls this one of the core benefits of skills: with scripts to execute boilerplate actions, Claude can minimize token usage while increasing reliability and performance.